A real estate office assistant can't locate the listing layout her team reused each week, and some pages she had filed in folders seem to be missing. She recently moved everything from standalone Claude Design (claude.ai/design) to Claude.

A moved template arrives like any other project and isn't listed as a template, so she duplicates it to start a new listing. Pages in folders and other files are under All project files in the Pages menu. To remove an outdated page, she opens the Pages menu, clicks "…" next to the page, and chooses "Delete," which can't be undone.

She also wants to attach the folder of property photos on her computer. A local folder can't be attached on the web; Claude for Mac, Claude for Windows, or Claude Code handles that instead.